**Q: Am I right that Claude Code can wait on a deploy without sleeping and polling over and over?**

Yes, that is what the Monitor tool in Claude Code is for. Monitor runs a command in the background and feeds every output line back to Claude. Anthropic's changelog describes the result this way: Claude "can wait on a build or a deploy and respond when something happens, instead of sleeping and checking back." The difference lies in what triggers Claude's next step. In the sleep-and-check pattern, Claude pauses and then looks again. With Monitor, the command's output lines come to Claude, and Claude reacts to the event in the build or deploy itself.